**Why the first content block may not be the tool call**

Taking the first item of a Claude Messages API response's content array and treating it as the tool call is unreliable, because the response might open with text. Filtering on each block's type avoids assuming an order. In Python with the Anthropic SDK, a generator passed to `next` walks `response.content` (from `client.messages.create`) until it reaches the block whose type is `"tool_use"`:

```python
tool_use = next(block for block in response.content if block.type == "tool_use")
name, arguments, call_id = tool_use.name, tool_use.input, tool_use.id
```